The deal-tracker skill in Anthropic's investment-banking plugin (anthropics/financial-services) produces an Excel workbook as its output. The workbook has four parts: a pipeline overview listing all deals with one row each, milestone tracker tabs per deal, an action item master list, and a weekly review summary. A Markdown summary for distribution by email or Slack is an optional addition.